A platform team lead decided that contractors should run their coding sessions only on their own laptops, so he removed the cloud option from their role. Within a day, one contractor can no longer steer her laptop session from her phone, and another can't start a fix for a vulnerability finding.

Both symptoms follow from that one change. In Claude Enterprise custom roles, the Claude Code cloud sessions capability is the ability to run Claude Code sessions in the cloud. When it is off, users also can't use Claude Code remote control, which controls sessions on their own computer from claude.ai/code or Claude Mobile, and they can't start fixes in Claude Security.

If the contractors need either of those, the lead has to grant Claude Code cloud sessions again in one of their custom roles.